**Customer-managed key with EFS customer-owned storage**

A customer-managed key is strongly recommended by Anthropic for any workspace that uses customer-owned storage, the Enterprise Frontier Safeguards (EFS) feature that keeps the workspace's Sealed Safety Data in a bucket in your own cloud account. EFS is in beta. The recommendation isn't a requirement, so a workspace can use the bucket without one. The customer-managed key is an addition beyond the bucket's own KMS key.